**Q: I'm new to this. Some of the programs my team uses were never designed to be automated. How could a Claude agent work in them at all?**

Computer use on the Claude Platform is built for that case. It lets you build agents that operate software they can see. The agent is given a screenshot, and it then clicks, types, and scrolls the way someone at the keyboard would.

Because the agent works from what is on the screen and uses the same kinds of input a person uses, it can work in applications that were never built for automation. Computer use is generally available on the Claude Platform, and Anthropic has added a browser use tool that extends it to web applications.